`builder().fromEnv()` is the chained form of environment credential lookup in the Anthropic Java SDK. Besides the standalone `AnthropicOkHttpClient.fromEnv()`, the client builder has its own `fromEnv()` step, after which further settings such as a custom header can follow. A Claude API key that is not scoped to one workspace relies on this form to send a workspace id along with the environment credentials.

```java
AnthropicClient client = AnthropicOkHttpClient.builder()
    .fromEnv()
    .putHeader("anthropic-workspace-id", "wrkspc_...")
    .build();
```